Every new bucket at a meal-planning startup gets the same hand-pasted snippet that rejects unencrypted connections. An engineer is about to paste it onto the Amazon S3 bucket that stores retained data for the startup's Claude recipe assistant.

The paste is unnecessary, and the Enterprise Frontier Safeguards (EFS) CloudFormation template for a customer-held bucket says not to edit the bucket policy after deploying. The policy already enforces TLS through this statement:

```yaml
- Sid: RequireTls
  Effect: Deny
  Principal: "*"
  Action: "s3:*"
  Resource:
    - Fn::Sub: "${RetentionBucket.Arn}"
    - Fn::Sub: "${RetentionBucket.Arn}/*"
  Condition:
    Bool:
      aws:SecureTransport: "false"
```

Any request for which `aws:SecureTransport` is `"false"` is denied, whatever the S3 action. The two resources cover the bucket and all of its objects, and the wildcard principal covers every caller, including the startup's own tools and the roles that Anthropic assumes.